**Onboarding a new hire who meets the words "alias" and "pinned snapshot"**

In a first week on a Claude project, a new engineer hears colleagues mention aliases and pinned snapshots and sees model IDs such as `global.anthropic.claude-opus-5-5` (Claude Opus 5.5 on Amazon Bedrock's bedrock-runtime) in config files. One link covers all three terms. How IDs, aliases and pinned snapshots work is explained at https://platform.claude.com/docs/en/about-claude/models/model-ids-and-versions, a Claude Platform page named "Model IDs and versioning".